**Q: How do I look up current price and model details for Kling 3 Pro from the terminal in QuickDesign?**

The QuickDesign skill lists two commands in the `@quickdesign/cli` tool for getting live facts about Kling 3 Pro:

```bash
quickdesign cost kling-3-pro -d 5
quickdesign video models | jq '.data[] | select(.slug=="kling-3-pro")'
```

The first command reports the cost at a given duration, and `-d 5` asks about a 5-second clip. The second lists QuickDesign's video models and pipes the output through `jq`, a JSON filter, which goes through the `data` entries and keeps only the one whose `slug` is `kling-3-pro`. The cost command is worth running for each length under consideration, because the skill says Kling 3 Pro has a discrete cost per duration.